In a workflow-automation product running on Claude Fable 5.1, users can connect a new service in the middle of a chat. The tool for that service did not exist when the chat began, and the current code inserts it into the request's tool list, which invalidates the reasoning so far.

Preserved thinking on the Claude API runs a prefix check, verifying that the context before each replayed `thinking` block is unchanged. Adding a plain tool breaks it as `tool_set_changed`, and rewriting an existing tool's definition breaks it as `tool_schema_changed`.

The `inline-tools-2026-09-15` beta offers a fitting route: append a `tool_addition` that carries the new tool definition. This form is append-only, meaning the definition is added to the conversation while earlier content stays as it was, so both breaks are avoided. The product leaves its original tools frozen and appends a `tool_addition` when a service is connected. The option requires that beta.